The `x-should-retry` header is the first thing to inspect when Delete project fails to return 200. In the Compliance API for Claude Enterprise, deleting a project in claude.ai's new projects experience follows a first-match rule, and `x-should-retry: false` is matched ahead of everything else. It means the call must not be repeated. That holds even for a 429 or a 5xx status, which would otherwise be retried.